Justin Spratt, Executive, AI Partnerships at Quantium, told Anthropic that demand for AI agents over the next two to three years appeared to be exponential. Someone, he said, must build and manage those agents to ensure economic value is delivered to the client. The Australian AI and data analytics firm's executive did not see demand as the limit on this work; in his view the constraint was change management.